**Support reply: "Our gateway rewrites requests. Will that break Claude's thinking?"**

Thanks for listing what your gateway does. Models with preserved thinking, such as Claude Opus 5.6 and Claude Haiku 5.5, run a prefix check on the Claude API and some cloud platforms. Each thinking block you send back is checked against its prefix, meaning the `system`, `tools`, and messages that preceded it when Claude produced it. Here is how your four rewrites fare.

**Sorting keys and minifying the body.** This is safe. The API parses the JSON first and compares the result, so indentation and key order in the text on the wire play no part.

**Stamping `metadata` and capping `max_tokens`.** This is safe too. The comparison covers only `system`, `tools`, and messages. The same goes for `model`, `effort`, `tool_choice`, `thinking.display`, and other parameters.

**Moving `cache_control` markers.** These markers tell the API where to cache. Claude doesn't read them as content, so the check skips them.

**Adding tools marked `defer_loading: true`.** This one is conditional. A deferred tool isn't in Claude's context until something refers to it, and the check ignores it during that time. The exemption applies only while nothing has referred to the tool.

Those are the four categories of difference that never count: other parameters, JSON formatting or key order, cache markers, and unreferenced deferred tools. Your ticket also mentioned "tidying" tool descriptions. Please don't do that mid-conversation for tools already in Claude's context, because a single changed word in a tool description counts as a change.